**Splitting a code generation evaluation between two graders**

Judging whether generated code accurately addresses what the user asked for calls for flexibility, so Claude Academy's course on Claude with Google Cloud's Vertex AI assigns this criterion, Task Following, to a model grader: another AI model that evaluates the output. Confirming that a response holds only Python, JSON or regex without explanation, and that its syntax is valid, can be done programmatically. Those two criteria, Format and Valid Syntax, go to a code grader.